Daniel, a student building his first study-helper web app, has his server sending questions to Claude. Now he needs to write the part that handles the answer, and he is unsure what comes back or where the generated words will be.

With Claude on AWS Bedrock (Amazon Bedrock), the answer arrives as an assistant message. This is the message that AWS Bedrock sends back to the server, and it contains the response generated by the chosen model. The model is the one named by the model ID in the request, such as Claude Haiku or Claude Sonnet.

If a classmate types "Define quantum computing", that text goes out as the user message. The model processes it, and the assistant message that returns holds the definition. Daniel's server takes that response and forwards it to the classmate's browser.